**`PreToolUse:Bash hook failed` and `PreToolUse:Bash hook error: ...`**

Messages such as `PreToolUse:Bash hook failed` or `PreToolUse:Bash hook error: ...` appear in the Claude Code transcript when a hook has a problem. One cause is a hook script that exited with a non-zero code unexpectedly. Command hooks receive JSON on stdin, so you can test the script manually by piping in a sample and printing the exit code:

```bash
echo '{"tool_name":"Bash","tool_input":{"command":"ls"}}' | ./my-hook.sh
echo $?  # Check the exit code
```